The campaign-plan skill belongs to the Marketing plugin in Anthropic's knowledge-work-plugins GitHub repository. It generates a full marketing campaign brief covering objectives, audience, messaging, channel strategy, a content calendar, and success metrics. Its description names three kinds of occasion for using it: planning a product launch, lead-gen push, or awareness campaign; needing a week-by-week content calendar with dependencies; and translating a marketing goal into a structured, executable plan. The plugin is primarily designed for Cowork, Anthropic's agentic desktop application, and also works in Claude Code.